**Q: I've been going through the CLAUDE.md examples in anthropics/claude-code-playground. Does each author lay out their entry however they like, or is there a shared format?**

There is a shared format. Each entry in the `claude-code/claude-md/` directory, where real `CLAUDE.md` files from people on the team are kept one per folder, follows the repository's template at `_template/README.md`. The convention is wider than that one directory. The README for the parent `claude-code/` directory says that every entry in it follows `_template/README.md` as well as a pre-flight checklist, `_template/PREFLIGHT.md`, and that covers the hook examples, `settings.json` examples, workflows and mods too. To see the structure that a `CLAUDE.md` entry is expected to have, open `_template/README.md` in the repository.